Student-facing materials gained accessibility upgrades, and the lesson planning skill gained a step for lesson preparation, in a set of changes timed for educators heading back to school in August 2026. Anthropic described them as improvements across the skills that already existed in its product for U.S. K-12 educators, Claude for Teachers.